Dmitri is building a mock server so that his tests for Zoom account provisioning can run offline. He needs to know which URL patterns to register as routes.

Four are enough for the Zoom SCIM2 API, Zoom's API for managing users and groups. The Zoom Plugin's SCIM2 reference in Anthropic's knowledge-work-plugins repository lists these path templates:

```
/scim2/Groups
/scim2/Groups/{groupId}
/scim2/Users
/scim2/Users/{userId}
```

A path template is a URL pattern whose braced part is replaced by a real value. The two bare paths handle listing and creating, while the two with `{groupId}` or `{userId}` act on one group or one user. All 11 SCIM2 operations in the reference fall on these four templates, so Dmitri registers four routes and distinguishes the operations by HTTP method.